Dmitri repairs farm equipment and has a scanned warranty claim to complete. He wants to know the sequence Claude follows when it has only a picture of the page to work from.

FORMS.md in the pdf skill of the anthropics/skills repository lays out Approach B, Visual Estimation, the fallback for scanned or image-based PDFs without usable text labels, in five steps:

1. Convert the PDF to images: `python scripts/convert_pdf_to_images.py <input.pdf> <images_dir/>`
2. Examine each page image and note rough pixel estimates for labels, entry areas and checkboxes. These don't need to be precise yet.
3. Refine the coordinates by zooming in on cropped regions around each estimate.
4. Create `fields.json`, the file of field positions and text, with the refined image coordinates.
5. Validate the bounding boxes with `python scripts/check_bounding_boxes.py fields.json`.

Dmitri's claim is filled after any errors from the last step are fixed.